**Q: I'm new to teaching third grade. I assumed a science lesson from Anthropic's `k12-lesson-plan-creation` skill would open with me explaining the concept and then showing a demo. Is that how it starts?**

No. For grades 3–5, the skill's science reference opens with a Launch Phenomenon of 5–10 minutes, in which you present a specific, puzzling event that students can observe and you do not reveal the explanation. You ask, "What do you notice? What do you wonder? What questions do we need to answer to explain this?" The opening also has you post the lesson's driving question and make an explicit link to earlier lessons, using a prompt such as "Last time we figured out ___. Does that help us here?"